An auction house generates lot descriptions with Claude from three small services written in Python, TypeScript and PHP. All three stream tool input live, but only some of them ever store a malformed lot.

With `eager_input_streaming` on, the Claude API does not validate the input, so the outcome depends on which Tool Runner (beta) helper defines the tool:

| Helper | Input that fails the schema |
|---|---|
| TypeScript `betaZodTool` (Zod) | `run` is never called |
| Python `@beta_tool` on a function with typed parameters | `run` is never called |
| TypeScript `betaTool()` | `run` gets whatever was parsed |
| PHP `BetaRunnableTool` | `run` gets whatever was parsed |

Here the TypeScript service uses `betaTool()` and the PHP service uses `BetaRunnableTool`, so those two pass unchecked data along. Each needs validation inside `run`, or `eager_input_streaming` left off for that tool.